An unanswered Safety Case in Enterprise Frontier Safeguards (beta) doesn't stay open indefinitely. Anthropic closes it once 7 calendar days pass without a valid response, and Anthropic may suspend access if the case stays unanswered. A team that needs more time should tell its Anthropic account team before the 7 days end. Giving that notice doesn't move the closing date, and the Safety Case still closes on time.